**How often can we poll or update the Claude IP allowlist? We have several tools doing it.**

The budget is per organization, so your tools share it. The Admin API's IP allowlist endpoints (beta) allow each organization 300 read requests per minute and 60 write requests per minute. These limits are counted separately from those of other Admin API endpoints.

A write that changes nothing still counts toward the 60, so have each tool read the list and skip the `POST` when it already matches. If you go over a limit, the response is a 429, and its `retry-after` header tells you how long to wait before sending again.